**`list_calendar_events` plus `create_calendar_event`: checking before scheduling**

`list_calendar_events` and `create_calendar_event`, placed together in a Claude API `tools` array, let an agent inspect the existing schedule before it adds anything. Anthropic's tool-using agent tutorial shows this with `claude-opus-5-6`. The user asks what is on Monday, March 30, 2026, and wants a one-hour planning session that day without conflicts. In the tutorial's expected output, Claude finds a meeting from 2pm to 3pm and books the session for 10am to 11am.